A single request in which Claude cleans a dataset and writes a summary file leaves data behind on two different clocks. The uploaded dataset, the artifacts from running code and the outputs were all processed inside a server-side sandbox container, and such container data is kept for up to 30 days. If the summary was created in the Files API, that file has no such limit and remains until the developer deletes it. These are the retention rules of the code execution tool on Claude Platform.